A new Claude Code session in VS Code or the terminal proceeds without stopping for routine approval. That does not mean actions go unchecked: a second model known as the classifier reviews things like network requests and shell commands. This default behavior is auto mode. It differs from manual mode, where Claude asks the user before it changes a file or runs most commands.